**Variables Claude Code sets for `headersHelper`**

`CLAUDE_CODE_MARKETPLACE_URL` and `CLAUDE_CODE_MARKETPLACE_NAME` are the environment variables Claude Code sets for a `headersHelper` command on a marketplace's `url` source. `CLAUDE_CODE_PLUGIN_NAME` and `CLAUDE_CODE_PLUGIN_ARCHIVE_URL` are the ones it sets for a command on a plugin's `marketplace.json` entry. The command itself prints HTTP headers for archive downloads and requires Claude Code v2.1.238 or later. On the first fetch after a user adds a marketplace by URL, `CLAUDE_CODE_MARKETPLACE_NAME` is unset, because that fetch is what supplies the name.